Two benchmark figures for the Claude API's advisor tool (beta) describe prompts slightly different from the ones Anthropic publishes. Roughly 7.5 percentage points, for a Claude Haiku 4.5 executor on coding, and roughly 7 to 10 points, for an Opus executor on under-calling tasks, were each measured on a close variant. After those measurements, the Hard rule (consult before the first state-changing action) in the Haiku coding block and the Opus checkpoint block gained its read-only carve-out, which exempts orientation commands.